**Q: Can the customer incident review get drafted automatically once an incident is resolved, without me kicking it off?**

Yes, with a scheduled task in Claude Cowork. Either ask Claude to set one up or open **Scheduled** in the sidebar. If you have already saved your review process as a skill named `/incident-review`, you can use this prompt:

```
Set up a scheduled task for every weekday at 9am: check for any #inc- channel marked resolved in the last 24 hours, run /incident-review on it, and write the draft to Support/Incidents/<incident-id>/customer-review.md.
```

Each weekday at 9am, the task finds newly resolved war rooms and writes the first cut to the incident folder. For a folder on your computer, keep the computer on and awake with the Claude desktop app open.